`environment_key` set on an `EnvironmentWorker` outranks the `ANTHROPIC_ENVIRONMENT_KEY` variable when `handle_item()` is called without a key. `handle_item()` is the Anthropic SDK method that services one already-claimed work item in a self-hosted Claude Managed Agents environment. It checks the worker's own key first and falls back to the variable afterwards. The method also deals with non-session work items by itself: it ignores them and force-stops them, so the calling code does not have to filter them out.